**Briefing: TRES Finance trigger queries and their special arguments**

In the tres-report-create skill of the TRES Finance plugin for Claude Code, a report is created by calling a GraphQL trigger query with export parameters. The queries differ in what they accept.

**`transaction`** is the skill's default for transaction, ledger or cost-basis reports when a report's `entitiesType` (the category that maps a report to its trigger) is new or unclear. It also triggers `ROLLUP_BREAKDOWN`, which needs the rollup parent hashes to decompose in `identifier_In: [String]`. Leaving that filter out produces an empty report.

**`organizationBalance`** is the default for balances or assets. With neither of its point-in-time arguments it yields current balances. Supplying `balanceDate: DateTime` reconstructs balances at that date, the route known as Time Capsule, and `RAW_BALANCES` sent with `balanceDate` is promoted to `HISTORICAL_BALANCE`. Supplying `commitId: UUID` draws on one specific commit snapshot.

**`internalAccount`** is the default for accounts or metadata.

**`loginHistoryExport`** serves the `LOGIN_HISTORY` report and has a shape of its own. It accepts three arguments only, with no currency, limit or timestamps, and it returns `success` and `reportId`:

```graphql
query($exportFormat: String!, $exportName: String!, $outputFormat: ReportOutputFormat) {
  loginHistoryExport(exportFormat: $exportFormat, exportName: $exportName, outputFormat: $outputFormat) {
    success
    reportId
  }
}
```

Both `exportFormat` and `exportName` are declared as `String!` in this query, while `outputFormat` uses `ReportOutputFormat`.